Complex integrations with external healthcare systems, backend systems and analytics platforms processing patient interactions are the technology areas where a Claude Code pilot delivered results over three months. The pilot belonged to Medgate, a telemedicine company connecting patients in Switzerland and Germany with doctors, and the list of areas comes from Anthropic's customer case study.